**How many events should a test fixture emit to imitate a streamed compaction summary from the Claude Messages API?**

Three. With threshold compaction (beta header `compact-2026-01-12`), the API summarizes older context once input tokens reach your trigger and returns the summary in a `compaction` block. In a stream, that block arrives in this order:

1. `content_block_start`, whose block type is `compaction`
2. one `content_block_delta`, with delta type `compaction_delta`, carrying the complete summary
3. `content_block_stop`

Don't model the fixture on a text block. The summary has no intermediate streaming, so a fixture that splits it across several deltas would exercise a sequence that differs from what the API sends. Put the entire summary string in the single delta.